The signage screen in a secondary school's lobby shows whatever it finds in `output.txt` on the local disk. A timetable tool written for Node.js has the ID of a text file held on Claude Platform and must place its contents under that name.

The Claude Files API's TypeScript download call returns a response, and the caller decides where the content is saved. The body is read with `arrayBuffer()`, converted to a Node.js `Buffer`, and written with `fs.promises.writeFile`:

```typescript
import Anthropic from "@anthropic-ai/sdk";
import fs from "fs";

const client = new Anthropic();

const response = await client.files.download("file_011CNha8iCJcU1wXNR6q4V8w");
const content = Buffer.from(await response.arrayBuffer());
await fs.promises.writeFile("output.txt", content);
```

Changing the first argument of `writeFile` sends the content to another path. The `fs` import is needed for the last line. Use SDK 0.119.0 or later without a beta header; Amazon Bedrock and Google Vertex AI lack the Files API.